**Order of redline edits in vendor-agreement-review**

The `vendor-agreement-review` skill in the claude-for-legal commercial-legal plugin tells Claude to default to the smallest edit that achieves the playbook position, the playbook being the team's own recorded contract positions. Its order of preference runs as follows:

- Replace a word before a phrase: "twelve (12)" → "twenty-four (24)".
- Replace a phrase before a sentence: "paid by the Buyer" → "paid and payable by the Buyer".
- Restructure a subclause before replacing the sentence, for example by adding "(a)" and "(b)" to split a compound condition.
- Replace a sentence before replacing the clause.